To save money, the developer of a book-club discussion tool marks each novel's summary notes for reuse with `cache_control: { type: "ephemeral" }`. Her cost estimate treats the first request as ordinary input, and the actual figure comes out higher.

The estimate misses a feature of prompt caching in the Claude API: storing tokens in the cache is priced above uncached input, at roughly 1.25x. The response states how many tokens were written, in `response.usage.cache_creation_input_tokens`. With the TypeScript SDK she can log it after each call:

```typescript
console.log(response.usage.cache_creation_input_tokens); // written, ~1.25x cost
```

Those tokens get the 1.25x factor in her estimate, while `response.usage.input_tokens` holds the uncached tokens at full cost. The saving comes on later requests with the same prefix, where tokens appear in `response.usage.cache_read_input_tokens` at a lower, model-dependent price.